Graphite, the developer platform, explored AI-powered code review in early 2023 after development teams repeatedly asked for it. The early experiments were disappointing. Co-founder Tomas Reimers recalled in Anthropic's Graphite case study: "The models would hallucinate and confidently claim problems in pull requests that didn't exist." He added that incorrect but specific statements from the bot frustrated people.